A quality engineer at a bank spends her days compiling code, running checks, repairing what fails and starting again. She asks whether any financial company has found an AI model that holds up through that repetition.

That cycle is the Build-Test-Fix loop, an iterative development workflow, and Anthropic's customer story on CRED addresses it. According to the story, Claude Sonnet 4 outperformed other models in iterative development workflows, particularly the Build-Test-Fix loop. Its ability to break complex problems down into actionable steps also proved essential to CRED's workflows. The story explains why this mattered: the model's performance ensured greater accuracy and reliability, which are critical for a fintech platform handling sensitive financial data. When the engineer cites the finding, she should tie it to Claude Sonnet 4 and to the experience of CRED, a fintech platform in India.